**My workflow is "fetch each account, and if it's overdue, fetch its invoices." With programmatic tool calling, who handles the loop and the if?**

Claude's code does. Programmatic tool calling, available on models such as Claude Opus 5.6 with the code execution tool at `code_execution_20260120` or later, presents your tools as callable Python functions. Claude is trained on large amounts of code, so this format lets it use that strength.

Your workflow becomes ordinary Python control flow: a loop over the accounts, a conditional on the overdue status, and a chained call to the invoice tool. Those constructs take the place of a series of model round trips, one per tool call, that regular tool use would need.